Students using a geometry tutor stare at a spinner while Claude works through a proof, and the developer has been faking progress captions with a timer. Thinking titles on the Claude API are the option to try: a `/v1/messages` request with `display: "titles"`, along with the beta header `thinking-display-titles-2026-12-01`.

Titles and thinking itself do not have the same eligibility in the Messages API. Thinking (`thinking`) and adaptive thinking are eligible both for HIPAA readiness and for zero data retention (ZDR), Legacy and the beta Enterprise Frontier Safeguards (EFS) form alike. Thinking titles are ZDR eligible but not HIPAA eligible. The API enforces this limit: a request from a HIPAA-enabled organization that sends the `thinking-display-titles-2026-12-01` header returns a 400 error. Such an organization leaves that header out and can still use thinking.